**`allowed_tools` and the double-slash Read rule**

`allowed_tools` in `ClaudeAgentOptions` (Claude Agent SDK for Python) decides which tool calls run without a permission prompt. The Claude Cookbook's scheduled repository reviewer uses it to scope Read to the repository under review, while Glob and Grep are granted bare. Since `repo` is an absolute path, the f-string below renders a rule beginning `Read(//`, and that double slash is intentional. A rule with one leading slash anchors at the settings source, not the filesystem root, so it matches nothing and `dontAsk` mode denies all reads.

```python
allowed_tools=[f"Read(/{repo}/**)", "Glob", "Grep"],
permission_mode="dontAsk",
```